A bug-tracker product has a button that asks a Claude agent to summarize open issues. When it feels slow, the developer compares timestamps across separate traces by hand, and would like one timeline from the click down into the Claude API.

With the Anthropic SDK, set up SDK tracing in the application and call the SDK from inside one of your own OpenTelemetry spans. This Python example sends a user message to an existing Managed Agents session, `session`, through an Anthropic `client`, using the `beta` namespace:

```python
from opentelemetry import trace

tracer = trace.get_tracer("my-service")

with tracer.start_as_current_span("summarize_issues"):
    client.beta.sessions.events.send(
        session.id,
        events=[
            {
                "type": "user.message",
                "content": [{"type": "text", "text": "Summarize the open issues"}],
            },
        ],
    )
```

The result nests three levels: `summarize_issues` contains the SDK span, which contains the API span. Send all of these spans to the same observability platform so that it can show them as one trace.